An engineering director wants every developer's Claude Code sessions to follow the company's coding conventions. Her administrator, Farah, had held back from pushing these instructions centrally because doing so made a security approval dialog appear, and people wrote in asking whether something was wrong.

The fitting tool is a managed CLAUDE.md, delivered as `claudeMd` in server-managed settings. Claude Code 2.1.260, released September 3, 2026, changed server-managed settings so that `claudeMd` no longer triggers the security approval dialog. Farah can distribute the conventions this way to users on that version without causing the prompt.

The exemption is narrow. Hooks, shell-command settings, sandbox settings and unsafe `env` settings still require approval. If Farah adds any of those alongside `claudeMd`, she should tell developers to expect the dialog.